Sofia administers a third-party (3P) deployment of Claude Desktop whose configuration comes from a bootstrap server. After the fleet updated in late July 2026, she found telemetry switched off, although she had edited nothing and her host is not a FedRAMP host.

A changed default explains it. Claude Desktop v1.24012.0 (2026-07-21) changed telemetry on bootstrap-server deployments to default to disabled until the server explicitly enables it. Previously that default applied only to FedRAMP hosts. To get telemetry back, Sofia has to make her bootstrap server enable it explicitly, because leaving it unspecified keeps it off.

Administrators gained a control in the other direction too. The same release added the ability to disable error and usage reporting through bootstrap configuration.